Splitting a 90-minute job into many short ones is the workaround that a genealogy site's developer has sketched. His Java program, run in GitHub Actions, has Claude summarize old parish records, and he assumes each job gets only one GitHub login token.

The split is unnecessary. With Workload Identity Federation (WIF), the Anthropic SDK exchanges GitHub's identity token (a JWT that lasts roughly 5 minutes) for an Anthropic access token and rereads `ANTHROPIC_IDENTITY_TOKEN_FILE` on each refresh. GitHub's token-request endpoint, `ACTIONS_ID_TOKEN_REQUEST_URL`, stays valid for the entire job, so a new JWT is available at any point.

A job that outlasts the Anthropic token's lifetime has three ways to supply one:

1. Rerun the fetch step periodically.
2. Wrap the fetch in a background loop.
3. Pass the SDK a token provider that calls `ACTIONS_ID_TOKEN_REQUEST_URL` directly instead of using the file path.

The third is unavailable in Java, so he chooses between the first two.